**I'm a new owner of our organization on claude.ai and I'm thinking about making people get sign-off before their skills show up for everyone. Where do those requests end up?**

They go to one queue. The setting you're describing is called Requires review, one of three choices that owners have in admin settings on claude.ai for publishing skills and plugins to the organization's library; the other two are Open and Off. Under Requires review, members' requests to publish a skill or plugin land in that single queue. New versions of a skill or plugin that is already published go through the same setting.